An onboarding guide for a real-estate listing writer tells brokerages to "set your monthly spend limit." One brokerage changes a setting with that name and restricts all of its Claude usage, including its in-house tools.

Two settings share similar wording in Claude Platform's Linked billing, a beta feature in which a customer's Claude organization pays for an app's requests:

* **The app's spend cap** is a US dollar amount that limits what this one app can bill the customer each month. The approval page on `auth.claude.com` labels it a monthly spend limit.
* **The organization's Monthly spend limit** limits all of the organization's usage. It is set under Spend limits (`https://platform.claude.com/spending/spend-limits`).

The guide should point brokerages to the first. It should also mention that the app's cap can be higher than the organization's limit, and that either one can refuse the app's requests.